**What turning off web tools leaves open**

Web tool and MCP settings on a self-hosted Claude Managed Agents server have no effect on images and documents that a message sends by URL. Even when web tools are off, the Claude API can load such content from any site. Because a URL is able to carry data to the site that it names, inspect the URLs in any message from an untrusted source before you pass that message to a session.